# Sign-off checklist for a Helm change to an MCP tunnel

Fill in this checklist before changing a Kubernetes deployment of the Claude Enterprise MCP tunnel stack. It also serves installs run through Argo CD or `kubectl apply`, which follow the Helm instructions unless tool-specific steps exist.

**Which kind of tunnel is it?**
- [ ] I opened the tunnel's page in claude.ai. It shows no **Beta** badge, doesn't say **Beta token**, and has a **Connect tokens** section.
- [ ] If any of those three checks failed, I treated it as a research preview tunnel and read the procedure for upgrading from research preview first.

**Do the values exist?**
- [ ] I ran `helm show values` with the chart address and compared my keys with the full output.
- [ ] For tainted nodes, I set `tolerations`, and I set `nodeSelector` so that the pods stay on those nodes.

**Can `mcp-proxy`, the stack's proxy, read its CA bundle?**
- [ ] Where `upstream.tls.ca_file` names a bundle for verifying `https://` routes, the bundle is mounted in the proxy's container through `gateway.extraVolumes` and `gateway.extraVolumeMounts`. The field has no default. A Docker Compose deployment would use a read-only bind mount on the `mcp-proxy` service.

**Must the install run at the tunnel client limit?**
- [ ] If so, old pods stop before new ones start:

```yaml
gateway:
  strategy:
    type: RollingUpdate
    rollingUpdate: {maxSurge: 0, maxUnavailable: 1}
```

- [ ] If there is one replica, the approver knows that this strategy leaves the cluster with no connection during a rollout, and that it remains down when the new pod fails to connect.